Pulling context out of a dev tool, a project management system or a knowledge base, and then taking actions inside that same service, is something a developer can do from Claude Code by way of MCP servers. These servers expose both tools and resources, and Claude Code is able to access both. Anthropic described the ability when it announced remote MCP support for Claude Code on June 18, 2025, giving those three kinds of third-party service as examples.